**Choosing an MCP icon format that every icon-rendering client handles**

PNG and JPEG are the dependable choices for an icon in the Model Context Protocol (MCP), because any client that renders icons MUST accept `image/png` and `image/jpeg` (including `image/jpg`). WebP (`image/webp`) and SVG (`image/svg+xml`) carry only a SHOULD, so support for them is recommended and not guaranteed. An SVG scales well but calls for security precautions. These levels come from SEP-973, created 2025-07-15, which does not track protocol changes made after it became Final.